# Audit checklist for MCP tasks under SEP-1686

SEP-1686 (Tasks), a Model Context Protocol proposal created on 2025-10-20, is kept as a historical record of the experimental tasks feature shipped in the `2025-11-25` specification. The draft specification moves tasks into the `io.modelcontextprotocol/tasks` extension (SEP-2663), and the current specification holds the authoritative requirements.

A task augments a request so that its state and result can be queried later by task ID. The requestor is the party that sends the task-augmented request, and the receiver is the party that carries it out. Each item below is a SHOULD-level recommendation.

**On the receiving side**

- Write an audit log entry when a task is created, when it completes and when it is retrieved.
- Add the session or authentication context to those entries whenever that context is available.
- Watch for suspicious patterns. The two examples that SEP-1686 names are many failed task lookups and excessive polling.

**On the requesting side**

- Log task lifecycle events, both for debugging and for audit purposes.
- Keep track of each task ID together with the operation it belongs to.

**Recognizing messages that belong to a task**

Other messages can arrive while a task runs, such as an elicitation during task execution. SEP-1686 ties them to their task through the `modelcontextprotocol.io/related-task` key in `_meta`, and the key is the same whatever the type of the underlying request:

```json
{
  "modelcontextprotocol.io/related-task": {
    "taskId": "786512e2-9e0d-44bd-8f29-789f320fe840"
  }
}
```

A requestor that has recorded which operation this `taskId` belongs to can match such a message to that operation in its logs.